**Connecting a Terraform-managed agent to MCP servers**

Up to 20 MCP servers can be attached to one Claude Managed Agents agent through the Anthropic Terraform provider, each under a name that no other server in the list uses. Declaring a server is not enough by itself: the agent's `tools` must contain an `mcp_toolset` that references it, and unreferenced servers are rejected. The servers are declared in the `mcp_servers` argument of `anthropic_beta_agent`.